**Faulty and sound patterns in an LBO model, according to Anthropic's lbo-model skill**

The lbo-model skill in Anthropic's financial-services repository instructs Claude on completing leveraged buyout (LBO) templates in Excel. Several of its rules can be read as a contrast between a pattern that causes trouble and the one that it asks for.

| Area | Pattern to avoid | Pattern the skill asks for |
|---|---|---|
| Interest | Calculated on the average or ending balance | Calculated on the Beginning Balance |
| Cash sweep (cash applied to debt paydown) | Ignoring the order among debt tranches | Respecting the priority waterfall |
| Debt balances | Going negative | Limited with MAX or MIN functions |
| Return cash flows | Incorrect signs | Investment negative, proceeds positive |
| XIRR | No dates | Corresponding dates supplied |
| IRR | Gaps between periods | Cash flows in consecutive periods |
| Sensitivity table | Excel's DATA TABLE function | Explicit formulas referencing row and column headers |

The interest rule exists to break a circular reference. Interest affects cash flow, cash flow affects paydown, and paydown affects the ending balance, so interest based on the ending balance loops back on itself. The sweep rule reflects the fact that multiple tranches usually have a priority order.

IRR and XIRR are Excel's internal-rate-of-return functions. The companion measure, MOIC, is Total Proceeds divided by Total Investment.

DATA TABLE is avoided because it may not work with openpyxl, the Python library used for standalone .xlsx files. The explicit formulas rely on mixed references, such as `$A5` for the row input and `B$4` for the column input. If all cells in the table show the same value, the formulas aren't varying correctly, since each cell should differ.